An engineer at an online bookshop is preparing to host a catalog-cleanup agent on Kubernetes. She has started drafting a script to create the tables by hand, and she assumes that a database will appear on the cluster once the install finishes.

With self-hosted Claude Managed Agents, the split is the reverse of what she expects. The `cma-server` Helm chart, one of two in the release archive, applies the database schema itself, so her table script is unnecessary. The chart also runs two servers behind a Kubernetes Service in the namespace `cma-server`.

The database, however, is hers to supply. PostgreSQL stays outside both `cma-server` and the second chart, `cma-sandboxes`. She provides PostgreSQL 16 or later at an address that the cluster can reach, creates the `cma_server` role and database there, and points the chart at it through `database.url` in the values file.